**How does asset-comps classify competitor drugs?**

Each competitor in `enumeration.json`, the Phase 1 file of the asset-comps skill in Anthropic's anthropics/life-sciences repository, is assigned one `category` out of six: `same_target`, `target_specific_soc`, `baseline_soc`, `adjacent_mechanism`, `other_pipeline` or `withdrawn_failed`. A separate numeric field, `threat_level`, sits next to the category. The record also keeps `aliases`, a list of other names for the drug, such as a code name, a brand name or a regional partner's name. The relevant fields of a competitor entry look like this in the schema:

```json
{
  "name": "[drug name]",
  "aliases": ["[code name, brand name or a regional partner's name]"],
  "category": "[same_target|target_specific_soc|baseline_soc|adjacent_mechanism|other_pipeline|withdrawn_failed]",
  "threat_level": 1
}
```